**Letting Claude choose when to search and what to search for**

One search run before the request to Claude might miss some of the articles a question needs, for example when a customer asks about both returns and the warranty. An app built on the Claude API can hand the timing and the wording of searches to Claude instead. Claude doesn't carry out the searches itself, because running each one remains the app's job. The app sets this up by giving Claude a tool that searches its documents.